**Q: I used to call `logging/setLevel` to get server logs. How does that work in MCP 2026-07-28?**

That RPC has been replaced by a per-request setting. In Model Context Protocol (MCP) version 2026-07-28, the client opts in to log messages by setting the optional key `"io.modelcontextprotocol/logLevel"` in a request's `_meta`, with a `LoggingLevel` value:

```json
"io.modelcontextprotocol/logLevel": "warning"
```

Leave the key out and the server MUST NOT send any `notifications/message` notifications for that request, so you need to set it on each request whose logs you want.

Be aware that the replacement is itself deprecated as of protocol version 2026-07-28 (SEP-2577). It remains in the specification for at least twelve months, and MCP's deprecated features registry has the details.